**What's the difference between `"omitted"` and `"summarized"` for streamed thinking, and which do I get by default?**

*Building a reasoning panel on the Claude API and want to pick correctly.*

These are values of the thinking display setting, which determines what text the `thinking_delta` events in a Messages stream carry.

With `"omitted"`, the deltas carry no text. That is the default on Claude 4.7 and later models and on Claude Mythos Preview, so on those models your panel stays blank unless you change the setting.

With `"summarized"`, the deltas carry a summary of Claude's reasoning. Timing depends on the model: the summary either streams while Claude thinks or arrives after the reasoning ends. Choose `"summarized"` for a reasoning panel, and design it to work in both cases instead of assuming that text appears continuously during thinking.